**Locating the point of no return in CMEK setup**

Setting up a customer-managed encryption key (CMEK) from AWS KMS includes one commitment that can't be reversed, and it falls at a different place in each Claude product.

**Claude Platform: the workspace attachment.** After the key has been added and verified in the Claude Console, the admin binds it to a workspace in three moves. First, the workspace is chosen from the dropdown menu at the top of the Data retention page. Second, the key is selected under **Encryption key**, followed by **Save**. Third, the admin ticks the checkbox stating that they have read the CMEK documentation and clicks **Confirm**. From then on the workspace keeps that key.

**Claude Platform by script.** The Admin API can add the key and attach it to a workspace in place of the Console. An attachment made this way is just as permanent, so the workspace and key that a script targets deserve review before it runs.

**Claude Enterprise: the Add button.** Setup takes place in claude.ai, under **Encryption keys** on the **Data and privacy** page of **Organization settings**. The sequence is **Add key**, **Display name**, **AWS KMS**, the CMEK-documentation checkbox, **Continue**, the key ARN and **Add**. The checkbox comes before the ARN is entered, and adding the key is itself the irreversible act, covering the whole organization.

**What permanence means on both products.** Once the key is in use, you can't remove it and you can't replace it. The key also has to keep existing in AWS KMS: if it is deleted, Anthropic has no way to recover the data it protects.